**`pr.number`, `pr.url` and `pr.review_state`**

`pr.number` and `pr.url` describe the open pull request for the current branch in the JSON that Claude Code sends on stdin to a status line script. They mirror the PR badge in the footer. They are absent when you are not in a git repository, until a pull request is found, or once it merges or closes. `pr.review_state` gives the review status: `approved`, `pending`, `changes_requested` or `draft`. It may be absent on its own even when `pr` is present.